Data exfiltration, credential misuse, prompt injection, and sandbox escape are four of the ways an agent on a self-hosted Claude Managed Agents server can go wrong. A team investigating one of them wants an account of the agent's actions, evidence to back that account, and advice on the repair. All three come together in a finding from risk detection, which reviews agent sessions for these categories and others.